**Q: Let me check my understanding of `thinking` in the Claude Messages API. With adaptive, Claude picks how much to think, and with enabled, I set a budget myself?**

That's right. With `{"type": "adaptive"}`, Claude decides when and how much to think. With `{"type": "enabled"}`, known as manual extended thinking, you set a `budget_tokens` of at least 1,024. The smallest allowed budget looks like this:

```json
{"type": "enabled", "budget_tokens": 1024}
```

Two conditions apply. Thinking tokens count toward your `max_tokens` limit, so account for them when you choose that limit. Also, which `type` values are accepted depends on the model, so confirm that your model accepts `"adaptive"` or `"enabled"` before relying on either one.